**Q: I have a listener class that compiled against one Zoom Windows SDK release. The required methods stay the same across versions, so it should build on any other release too, correct?**

A: You can't count on that. The Zoom plugin's build-errors guide, in Anthropic's knowledge-work-plugins repository, warns that SDK versions may have different required methods and says to always check the headers of your specific SDK version. The required methods are the pure virtual ones, which the headers mark with `= 0`, so a text search lists them:

```bash
# Search for pure virtual methods in interface
grep "= 0" SDK/x64/h/meeting_service_interface.h
```

Compare that output with what your class implements. Any pure virtual method you leave out leads to the "cannot instantiate abstract class" error.